`thread_already_continued` and `thread_continue_in_flight` are error codes that a continue request on a message thread can return (beta `message-threads-2026-08-12`, Claude Messages API). Code that sends `thread` by hand answers both with a replay: the full conversation goes out with `thread={"type": "create"}`, starting a new thread. That holds even when the previous reply was itself produced by a replay. `thread_not_found` is treated more narrowly. It triggers a replay only if the last reply did not come from one; otherwise the conversation stops using threads.